Consolidating Claude user profiles in the organization that serves your end customers on the Claude API might require repointing a cloud account or project that was linked elsewhere. You won't complete that change on your own: the Verification Portal refuses anything already linked to another organization. The same holds if you need more links than the portal allows for your Amazon Bedrock accounts or Claude Models on Google Cloud (Google managed) projects. Both requests, moving a link and exceeding the limit, go to your Anthropic account team.